What does it cost to warm the Claude prompt cache before users arrive, and how can an application tell that it worked? A `max_tokens: 0` request generates nothing, so no output tokens are billed. If the prefix wasn't cached yet, storing it is charged as a cache write, just as it would be on an ordinary Messages API request. The response field that reveals whether the write took place is `usage.cache_creation_input_tokens`.